`phone:patch:alert_setting:admin` and `phone:patch:alert_setting:master` are the granular OAuth scopes for Zoom Phone's Update an alert setting endpoint, according to the granular-scopes reference in the Zoom plugin from Anthropic's knowledge-work-plugins repository. The action word in both strings is `patch`, not `update`, even though the endpoint name starts with "Update" and webinar scopes such as `webinar:update:survey` use `update`.